Members of a knitting-pattern helper type questions for a while, then upload a snapshot of a tangled row, and that turn fails although the chat is fresh.

With message threads, in beta on the Claude API (header `message-threads-2026-08-12`), the stored conversation can't absorb every kind of new content, and the continue request can return a 404 with `thread_not_found`. Content-related triggers include:

- The first image in a conversation that had none.
- With async tools, a `tool_result` block with `status: "running"`, or a later `tool_result` block for such a call.
- A `compaction` block in the previous response.
- A `compaction` block with a summary among the new messages.

The helper should send its full copy of the chat, snapshot included, in a `"thread": {"type": "create"}` request with `system` and `tools`, then carry on from the new response `id`.